**Q: My understanding is that shared-drive files need `supportsAllDrives=true` on most per-file calls, but that export is the exception. Have I got that right?**

Yes, that matches the Google Drive API v3 reference in the google-drive-api skill of the claude-tag-plugins repository. When a file lives in a shared drive, pass `supportsAllDrives=true` on the per-file calls that accept it: get, update, copy, delete and download. A metadata read looks like this:

```
GET /files/{fileId}?supportsAllDrives=true&fields=id,name,driveId
```

The `files.export` method, which converts a Google Workspace file to another format through `GET /files/{fileId}/export`, does not take the parameter. Leave it off export requests, even when the file being exported belongs to a shared drive.